In testing, a gym's membership agent sometimes stalls just before pausing someone's subscription. The Python SDK helper that executes its functions is running, yet that one call never happens.

The helper is the Claude Managed Agents session tool runner, available in Python, TypeScript and Go, and it only executes custom tool calls. It doesn't decide on approvals. When an `agent.custom_tool_use` event has an `evaluated_permission` of `ask`, your own event loop still has to allow or deny the call by sending a `user.tool_confirmation`. The latest SDK holds the call until then.

This isn't limited to `always_ask`. The `auto` permission policy can return `ask` too, which explains the occasional stall. An older SDK can run every call, even a denied one, so upgrade before setting either policy. For a client with approvals that real users depend on, start from the reference custom tool loop instead.